Giulia maintains a spreadsheet that matches Claude model names to the IDs Amazon Bedrock expects, and she is tired of updating it. She also wants her fintech team's Claude Code users to see just a short list of models.

The Claude apps gateway, a self-hosted service between Claude Code and model providers (its upstreams), does the mapping itself. With this line in `gateway.yaml`, it translates model names per upstream from a built-in catalog, turning `claude-opus-4-8` into `us.anthropic.claude-opus-4-8`, for example:

```yaml
auto_include_builtin_models: true
```

To expose only specific models, Giulia sets the option to false and adds a `models:` list.

Some cases call for a `models` block in any event: provisioned-throughput ARNs, non-US regions, and Opus 5.6 and Sonnet 5.6. If her team moved to a European Bedrock region, she would have to add one.